**I've run plenty of software rollouts. What would I be able to do after "Deploying Claude Enterprise with Confidence" that's specific to Claude Enterprise?**

This Claude Academy course builds its skills around the five Claude Enterprise configuration decisions: Structure & Identity, Access, Governance, Spend, and Visibility. You learn to make and defend those decisions, which determine whether Claude becomes infrastructure at your company. For each one, you choose among the options and weigh what it costs to change your mind later. The course also teaches you to read how the decisions connect and to predict how a change to one setting cascades across the others. Finally, you turn the work-along companion, your running record of decisions and owners, into the rollout plan for kickoff.